A copywriter at a small bakery chain gave a batch of seasonal product descriptions to AI. The results arrived quickly and read smoothly, and she is tempted to send them to the printer as they are. Claude Academy's AI Fluency for Creative Work course advises one more step before she does so: check finished work against your standards.

The advice is a key takeaway of the Delegation and Diligence lesson, which covers when and how to apply AI to creative work. The measure is the copywriter's own standard for her writing. In practice she reads each finished description and asks whether it meets the bar she sets for her work. The same lesson lists three Diligence checks, Creation, Transparency and Deployment, that help people delegate to AI responsibly.